**`PreToolUse` timeouts in Claude Code**

On the `PreToolUse` event, a `command`, `http` or `mcp_tool` hook that times out doesn't block the tool call, except for hooks whose failure blocks the action. The call continues through the normal permission flow. Setting `onFailure: "block"` blocks the call on a timeout; it requires Claude Code v2.1.295 or later, and v2.1.328 or later on `mcp_tool` hooks. An Agent SDK callback hook is different, since exceeding its timeout blocks the tool call. `PreToolUse` timeouts also work differently if you use Code Mode.